A site reliability engineer named Tomasz tries to look up his organization's cloud bucket record through Terraform, and the run ends with a 404 even though he typed the ID carefully.

He is using `anthropic_beta_external_storage` in the Anthropic Terraform provider, which is in public beta. It describes External Storage, a bucket in the organization's own cloud account to which Anthropic writes inference data from attached workspaces. Two conditions apply to it. It needs an organization-level credential, and the API returns a 404 if Anthropic has not enabled External Storage for the organization.

Tomasz therefore has two things to check besides the ID: whether the credential that Terraform runs with is an organization-level one, and whether Anthropic has enabled External Storage for his organization, since a 404 is the API's response when it hasn't.